**Where to find good examples for a Claude prompt**

Showing Claude what "perfect" means for a particular task requires input/output pairs of high quality, and scored test results can supply them. Suppose a meal plan prompt has been tested and one output earned a 10 while another earned an 8. The pair that earned 10 is the one to copy into the prompt as an example. When no output reaches 10, the highest available score serves as the cutoff. These scored pairs come from the HTML report of a prompt evaluation.